To get a concise pre-visit summary of recent assessments, treatment changes, lab trends, vitals and follow-ups, a primary care clinician can click a customizable button labeled, for example, "Summarize last three visits" or "search for a condition." The summary comes with citations that lead back to the notes, labs and problem list entries behind it. Claude Haiku 4.5 does the synthesis, and the feature is Elation Health's Clinical Insights.